**Where an Admin API key does not work in the Claude API**

An Admin API key is accepted for some organization endpoints of the Claude API, such as Retrieve API Key, but it is not a valid credential everywhere. One group of beta endpoints does not accept it and needs an OAuth access token carrying the `org:admin` scope. That group includes the federation issuer endpoints, under `/v1/organizations/federation_issuers`, and the federation rule endpoints, under `/v1/organizations/federation_rules`.